Claude Models on Google Cloud (Anthropic managed) uses the Claude Platform procedure for adding and attaching a Google Cloud KMS key as a customer-managed encryption key (CMEK). In the Claude Console, which you open from Google Cloud, you add the key under **Encryption keys** on the Data retention page, verify it, and attach it to a workspace. The required role differs: you need the `roles/claude.admin` IAM role instead of Organization Admin. As on Claude Platform, attaching the key can't be undone.